**Worked example: catching slow memory poisoning**

This hypothetical case applies recommendations from Anthropic's "Zero Trust for AI Agents" guide to an agent that keeps memory between sessions.

*The compromise.* An attacker alters one stored memory element. The guide treats this threat separately, in Phase 7 of its implementation workflow, because poisoned memory outlasts the session in which it was planted and goes on influencing behavior long afterward. Its defenses are isolation, integrity verification and limits on how long sensitive context persists.

*First chance to catch it.* The team follows the guide's advice to validate at every retrieval, not just at storage time. Each element carries a tag with its source and the conditions under which it was added, and its hash sits in a separate tamper-resistant log. An altered element fails the check, so it is rejected and the security team is alerted.

*Second chance.* Suppose the poisoned content still reaches the agent. During controlled deployment the team established behavioral baselines covering tool usage patterns, output characteristics and decision distributions. The agent now favors different tools than before. No single action raises an alert, yet the guide says such a shift warrants investigation. Because the team defined acceptable variance thresholds, the deviation is flagged for review. Continuous behavioral monitoring is how the guide expects teams to catch compromises that evade rule-based detection, including gradual drift from memory poisoning and slow-acting supply chain attacks.

*Recovery.* The team quarantines the suspected content for forensic analysis before deleting it, and rolls its versioned memory store back to a known-good state. The rollback procedure was tested before the incident, and criteria defined in advance decide between a full memory purge and targeted remediation.